**Q: I chat with Claude at claude.ai every day and now want to try the API. Isn't it all one account? And if not, do I need a second email address?**

They are two separate accounts, and you can have both. A Claude account is for using Claude at claude.ai. A Claude Console account is for accessing the Workbench and the Claude API. Since you want the API, the Console account is the one you need. A second email address isn't required, because you can use the same address for both accounts, and they remain separate even when they share it. To log in to the Console, choose either "Continue with Google" or "Continue with email."